The Claude Fable launch video involved a feasibility test built with Remotion. Anthropic's Thariq Shihipar wanted Claude to create a UI timed with the words he was saying, but he was not sure that was possible. According to his July 6, 2026 field guide to Claude Fable 5, he asked Claude to make a prototype video using Remotion and a transcription to see if the idea would work.